A developer at a manufacturing company is asked to add a "restore" button to an admin tool. A cleanup workflow removed the wrong project file yesterday, and someone also wants a conversation that aged out months ago.

The Claude Compliance API cannot back that button. It does not return content that the organization's retention policy has removed. It also does not return content hard-deleted through the Compliance API itself, meaning removed by a call to a `DELETE` endpoint. A hard-delete is permanent and has no recovery window.

Recovery has to rest on copies made earlier. Change the cleanup workflow so it retrieves and archives the target content before issuing the delete. For chats and files that must be kept longer than the organization's claude.ai retention policy allows, export them before the retention window expires. The restore button can then read from that archive.